Two request builders are on the to-do list for a moving company's quoting assistant: one for what customers type, another for notes that the company adds behind the scenes.

One builder is enough. Claude Managed Agents (beta) sends both through the same SendEvents envelope, a JSON object holding an `events` array, and only `type` separates them. A customer's text looks like this:

```json
{"events": [{"type": "user.message", "content": [{"type": "text", "text": "Hello"}]}]}
```

A company note uses that envelope with `type: "system.message"`, which appends system-level context for the current turn and later ones.

The builder should check the model before sending a note. `system.message` is supported on Claude Opus 4.8 and later, Claude Sonnet 5.5 and later, Claude Haiku 5.5, and versions 5, 5.1 and 5.2 of Claude Fable and Claude Mythos. Claude Sonnet 5 lacks support. The check applies to the agent's primary model.